Claude Sonnet 4.5 extended what the context searching system of Crunched, an AI Excel analyst, could do, according to Anthropic's case study. That system gathers the right workbook information for each task. Parallel tool calling let Crunched collect context from multiple workbook locations simultaneously. The extended context window let it process more information at once, reducing the risk of missing critical dependencies. Low latency enabled the real-time iteration that power users demand. Co-founder Michael Sakowski called Sonnet 4.5 "the best booster of our context searching system."